**Q: I'm on the ops side and don't write application code. Does Anthropic ship anything official for Claude that suits someone like me?**

Two of Anthropic's four kinds of official Claude API tooling fit that role. The first is the `ant` CLI, a command-line tool meant for shell scripting and interactive use. The second is the Terraform provider, `anthropics/anthropic`, which manages Claude Platform resources as code. With it you describe resources such as workspaces and agents declaratively. The remaining two kinds are the client SDKs, which are general-purpose Messages API clients, and the libraries and integrations, which expose Claude inside another framework's API surface. Reach for `ant` when you are scripting or working at a terminal, and for Terraform when you want resources defined as code.